Two years of menu planning at a restaurant group lived in an older-style claude.ai project, which its owner later upgraded. The operations developer now previews a cleanup by listing the project's sessions, and he treats that list as exactly what a delete will remove.

That reading fails for upgraded projects. Upgrading a classic project moves most of the owner's sessions in it to a project in the new projects experience, and until the delete, the Compliance API lists sessions from before the upgrade under the new project. When the Delete project endpoint deletes that project, those pre-upgrade sessions can remain.

Being listed under the project is therefore no guarantee of removal. The preview should flag earlier sessions as ones that may survive. Delete project can also delete some of them, so anything worth keeping gets exported first. These endpoints serve Claude Enterprise organizations only, through a Compliance Access Key.